**Parking a custom tool call until approval comes back**

A custom tool call that needs approval has to be kept somewhere between its arrival and its start. In a Claude Managed Agents session with async tools, the start signal is the server's echo of the confirmation, which comes after the person decides and the client sends `user.tool_confirmation`. An echoed denial starts nothing, and neither does an echoed `"allow"` for a call that has received a result in the meantime. The Python reference client holds these waiting calls, keyed by event ID, in a dictionary named `asked`.

```python
asked = {}

if event.type == "agent.custom_tool_use" and event.evaluated_permission == "ask":
    asked[event.id] = event
```